**I copied `SPIFFE_ENDPOINT_SOCKET` from our Kubernetes manifest onto a VM. The Idira SWA Agent listens in the same place everywhere, right?**

The value depends on the platform. `SPIFFE_ENDPOINT_SOCKET` tells a SPIFFE client library where to reach the Idira Secure Workload Access (SWA) Agent when your code fetches a JWT-SVID, the short-lived identity token exchanged for Claude API access through Workload Identity Federation.

```bash
# Kubernetes
export SPIFFE_ENDPOINT_SOCKET="unix:///tmp/swa-agent/public/api.sock"

# VMs and bare metal
export SPIFFE_ENDPOINT_SOCKET="unix:///run/swa-agent/api.sock"
```

Use the second line on your VM. On either platform, limit which processes can reach the socket: any process able to fetch the workload's JWT-SVID can call the Claude API as that workload.